A text adventure game generates room descriptions from a Go server. On Claude Opus 4.8 it never configured any reasoning. After a switch to Claude Opus 5 with the same request code, responses start to include extra blocks ahead of the description.

The meaning of an unset `Thinking` field changed between these models. On Opus 4.8 and Opus 4.7, leaving `Thinking` out of `anthropic.MessageNewParams` in the Anthropic Go SDK means no thinking. On Claude Opus 5, thinking is on by default: the same request runs adaptive thinking, where Claude decides when and how much to reason. It is equivalent to sending `anthropic.ThinkingConfigParamUnion{OfAdaptive: &adaptive}`, with `adaptive` an `anthropic.ThinkingConfigAdaptiveParam`.

The game can read only `anthropic.TextBlock` items and skip each `anthropic.ThinkingBlock`. It can also turn thinking off on Claude Opus 5, which is accepted at effort `high` or lower, with this `Thinking` value:

```go
anthropic.ThinkingConfigParamUnion{OfDisabled: &anthropic.ThinkingConfigDisabledParam{}}
```